After a PDF has been uploaded to the Claude Files API, a message can include it by ID. Rust code passes the ID from the upload result to `DocumentBlockParam::from_file_id`. In the Anthropic Rust SDK that type lives in the `anthropic::types::messages` module, alongside `ContentBlockParam`, which supplies the text block in this example.

```rust
use anthropic::types::messages::{ContentBlockParam, DocumentBlockParam};

let question = MessageParam::user([
    DocumentBlockParam::from_file_id(&file.id).into(),
    ContentBlockParam::text("Summarize this report."),
]);
```